**Before I drop a field from one of our endpoints, should my agent be using the Postman plugin's api-discovery? I assumed yes.**

Your assumption is correct. In the Postman plugin for Claude, `api-discovery` is intended to be used before you change or remove an HTTP endpoint or field. Part of its purpose is finding an API's consumers and its owner, which matters before a field disappears. The same component handles the more ordinary lookup tasks too: finding an API in the first place, integrating a public provider, and locating Postman resources that already exist.